Translating an archive of product manuals with Claude is a job where nobody is waiting at a screen, and such a job can run for half of what standard pricing would charge. The trade is that replies arrive asynchronously, to be collected later. The Claude API feature offering this 50% rate is the Message Batches API, whose endpoint is `POST /v1/messages/batches`. A developer writing in Java gets to it through the Anthropic SDK path `client.messages().batches()`.